**Finding out why Claude Code is stuck on an old version**

Daniel installed Claude Code globally with npm on his work laptop. Weeks later he noticed that colleagues had commands he lacked, and he could not tell whether his copy was updating itself at all.

Claude Code 2.1.153 (May 28, 2026) added two ways to see this. It began showing a one-time notice when an npm global install can't auto-update, with the `/doctor` command listing the fixes. It also made `claude doctor` show the result of the last update attempt.

Because the notice appears only once, Daniel may have missed it. He can run `/doctor` inside a session to read the fixes, and check the last update attempt and his version from the shell:

```
claude doctor
claude --version
```